An inventory script at a podcast network runs cleanly on a developer's laptop. When Claude executes the identical script, the call to list plugins comes back `403`, and the developer starts creating a key with more permissions.

Checking `error.details.error_code` first saves that effort. A `403` from the Claude Enterprise Plugins API can mean that the key lacks the required scope, but the code `sandbox_egress_restricted` names a different cause: the request originated in a sandbox where Claude runs code, and network access from that sandbox is restricted.

The fix is to change where the call is made. Send the request from outside the sandbox, as the laptop run already does. An Enterprise Admin API key is still needed there: `GET` endpoints such as `GET /v1/organizations/plugins` accept the `read:plugins` scope, and `POST` and `DELETE` endpoints accept `write:plugins`.